Viktor added `anthropic_family_tier` and `supports_1m` to his LLM gateway's model list last week, yet Claude Desktop acts as if nothing changed. A colleague had earlier filled the app's `inferenceModels` list with full model IDs.

That explains it. When every `inferenceModels` entry is a full model ID, Claude Desktop on third-party (3P) skips the gateway's `/v1/models` call, unless `modelDiscoveryEnabled` is `true`. The optional fields in that response then have no effect. This covers `anthropic_family_tier`, `is_family_default`, `display_name`, `description`, `supports_1m` and `max_input_tokens`.

Viktor moves the information into the app's configuration and uses the fields of the `inferenceModels` entries instead. `anthropicFamilyTier` takes the place of the gateway's tier field, and `supports1m` marks support for the 1M-token context window. The entry fields are spelled differently from the gateway's fields.